**Q: One of our departments runs on AWS and another on Azure. Which original Claude Desktop MDM keys belong to each cloud?**

The prefix tells you. In the baseline managed configuration, listed under Claude Desktop v1.3036.0 (2026-04-16), five string keys covered Bedrock: `inferenceBedrockRegion` (AWS region), `inferenceBedrockBearerToken` (AWS bearer token), `inferenceBedrockBaseUrl` (Bedrock base URL), `inferenceBedrockProfile` (AWS profile name) and `inferenceBedrockAwsDir` (AWS config directory). Two string keys covered Azure AI Foundry: `inferenceFoundryResource` for the resource name and `inferenceFoundryApiKey` for the API key. These are the names for plist or registry deployment. Later releases extended both sets: v1.6259.0 (2026-05-05) added AWS SSO keys for Bedrock, and v1.9255.0 (2026-05-26) added Entra ID tenant and client ID keys for Foundry.